Standard buffered tool streaming is the mode in which the Claude API holds each tool parameter value, validates it, and only then streams it back. A tool gets this mode by default when its definition omits the optional `eager_input_streaming` field and the request does not send the `fine-grained-tool-streaming-2025-05-14` beta header. For a large parameter, the client receives none of the value until Claude has finished generating all of it.